**Q: I have a 650,000-word archive. Claude Opus 5.6 has a 1M-token window, so it should fit in one request, right?**

A: Probably not. On Claude's current tokenizer, which was introduced with Claude Opus 4.7, 1M tokens is roughly 555k words, or about 2.5M Unicode characters. Your archive is around 95,000 words over that estimate.

The expectation would have been reasonable under the older ratio: models before Claude Opus 4.7 fit about 750k words in 1M tokens. The same token count simply holds fewer words on the current tokenizer. Both figures are approximations, so use them for rough sizing. Comparing your archive's character count with the 2.5M figure gives you a second estimate.